**Q: Which pip package do I need for Claude on Google Cloud, the Anthropic managed one?**

Install the Anthropic Python SDK with its Google Cloud extra:

```bash
pip install -U "anthropic[google_cloud]"
```

That is the install step for calling Claude Models on Google Cloud (Anthropic managed) from Python. This is the service where Anthropic operates the Claude API and Google Cloud handles access through your own project, so you sign in with Google credentials. You need Python 3.10 or later. Once the package is installed, your code imports the client with `from anthropic import AnthropicGoogleCloud`. Don't confuse that class with `AnthropicVertex`, which belongs to the separate Google managed service and has its own setup.